`openai-ads` is a skill in the OpenAI Ads by Markifact plugin, which is listed in the Claude marketplace. It works with OpenAI Ads, the ads shown in ChatGPT, through Markifact. According to its description, the skill is used for OpenAI Ads reports, account audits, product feeds, pixels and audiences, and for creating or changing campaigns, ad groups, ads and budgets.